# `app.connect()` comes after the handlers

`app.connect()` performs the handshake between an MCP App's UI and its host. An MCP App is interactive UI that an MCP server renders inside a Claude conversation, and `app` is an instance of `App`, the JavaScript browser client in `@modelcontextprotocol/ext-apps` 1.x. Assign `app.ontoolinput` and `app.ontoolresult` before awaiting the call, so the first tool-input and tool-result notifications aren't missed. Below, `lastArgs` stores the tool arguments and `show` is the function that draws a result.

```js
app.ontoolinput = ({ arguments: args }) => { if (args) lastArgs = { ...lastArgs, ...args }; };
app.ontoolresult = show;
await app.connect();
```